A contractor inherits an old C++ simulation tool and wants many agents porting it at once, but nobody can tell him which files rely on which.

Anthropic's July 16, 2026 article on code migrations with Claude Code calls the missing piece a dependency map. It shows which files to migrate first and which to keep in the same batch, so the work can be split for a parallel migration. Some languages and codebases have explicit manifests that make this easy. Legacy codebases and many popular languages, such as C/C++ and Python, need their dependencies discovered and mapped.

Claude Code can deploy agents to create and run a deterministic script that produces the map. The prompt in Anthropic's Migration starter kit uses a workflow to create a review-and-fix loop. The kit is a generalized template, not what the Bun or Python-to-TypeScript ports ran on.